**Related operations on different connections in MCP**

A client might perform one operation over one connection and a related operation over another connection or through a different process. It might also send requests that belong to several tasks, threads or conversations to a single server. The Model Context Protocol (MCP), version 2026-07-28, expects servers to cope with both situations: insisting on the same connection or process for related work is a SHOULD NOT, and readiness for requests from many tasks, threads or conversations is a SHOULD. These are part of MCP's statelessness rules for servers.